**We rotated a possibly leaked encryption key. Does that affect our self-hosted Claude Managed Agents upgrade?**

*A while back we suspected our deployment's encryption key was exposed and rotated it. I consider that closed. Nothing more to do when we upgrade, right?*

One step remains. If the encryption key was ever rotated because it might have leaked, you also replace the signing key, and the upgrade has a specific slot for it. The order is:

1. Stop running work.
2. Make the encrypted database backup and confirm that it finished without errors.
3. Replace the signing key.
4. Start the new release.

So the replacement comes after the backup and before the new release starts. The condition is a rotation prompted by a possible leak at any point in the past, and it holds for both Kubernetes and Docker Compose deployments of self-hosted Claude Managed Agents.